**Dynamic workflow runs and Amazon Bedrock**

Dynamic workflow runs, the background jobs in which a Claude Managed Agents (beta) agent has many agents work through a task in phases, cannot be started on Amazon Bedrock. The cause is a chain of two facts. Bedrock accepts a single type for the `multiagent` field, `coordinator` (`{"type": "coordinator", "agents": [...]}`). That type hands work only to the agents in its `agents` list and has no means of starting a run. The `workflows` setting belongs to `multiagent_20261001`, a type that Bedrock does not take.